For balance, an analysis agent's report should mention positive observations along with problems. Each finding should also point to its place with a file:line reference, meaning a file name and line number, each issue should be sorted as critical, major or minor, and recommendations should be specific and actionable. Those four requirements are the quality standards of the analysis agent template, Pattern 1, in the `system-prompt-design.md` reference of the plugin-dev toolkit in Anthropic's `claude-plugins-official` repository.